# Claude Managed Agents: Availability Timeline

**April 8, 2026: public beta.** Anthropic announced Claude Managed Agents, its APIs for building and deploying cloud-hosted agents, and opened it in public beta on the Claude Platform. Two features were more restricted than the product as a whole.

**April 8, 2026: research preview, access by request.**

- *Multi-agent coordination.* Agents can spin up other agents and direct them, which parallelizes complex work.
- *Outcomes.* A developer defines outcomes and success criteria, and Claude self-evaluates and iterates until it gets there. Anthropic describes Managed Agents as purpose-built for Claude. Traditional prompt-and-response workflows are supported as well, for developers who want tighter control.

**At the time of the announcement: private alpha at Notion.** One customer integration carried its own status. Anthropic reported that Notion lets teams delegate work to Claude directly inside their workspace, and that this was in private alpha inside Notion Custom Agents. In Anthropic's description, engineers ship code with it and knowledge workers produce websites and presentations, with dozens of tasks able to run in parallel while the whole team collaborates on the output.

**Newer capabilities.** Anthropic says that it adds capabilities regularly, and it groups the newer ones by what they let agents do:

| What agents can do | Capabilities |
|---|---|
| Learn across sessions | Built-in memory |
| Improve themselves | Dreaming, outcomes, multiagent orchestration |
| Run unattended | Scheduled deployments, with credentials stored in vaults |
| Operate inside a customer's own perimeter | Self-hosted sandboxes, MCP tunnels |